**Claude says the code "should now run correctly." Trust it?**

*New to this. I used the text editor tool with `claude-opus-5-6` to fix a bug, and the final reply explained the change and said the code should work now. Can I merge on that basis?*

Check first. After Claude changes a file through `str_replace_based_edit_tool`, the recommended practice is to verify the result yourself, and there are two ways to do it: run tests, or confirm that the code still works as expected. If your project has a test suite, run it against the edited file. If it has none, exercise the changed code and compare its behavior with what you expect. Because the text editor tool runs client-side in your environment, this check can be built into your application as a step that follows each edit.